**Practice problems: matching a model, a platform and an API for interleaved thinking**

Interleaved thinking lets Claude reason after a tool returns and before it acts again. For each setup, decide whether the feature is listed, and on what terms.

**1. Claude Haiku 5.5 in the Messages API on Amazon Bedrock.**
Available. Haiku 5.5 is one of nine models with available status across the Claude API, Amazon Bedrock, Amazon Bedrock (bedrock-runtime), Claude Platform on AWS and Claude Models on Google Cloud (Anthropic managed). The other eight are Claude Fable 5.1, Fable 5, Opus 5.5, Opus 5, Opus 4.8, Opus 4.7, Sonnet 5.5 and Sonnet 5.

**2. Claude Opus 4.8 in Managed Agents on Amazon Bedrock (bedrock-runtime).**
Not listed. Both Bedrock listings contain only the Messages API. Of the five platforms above, Managed Agents appears on the remaining three, each time with the models marked available in that platform's Messages API.

**3. Claude Haiku 4.5 in the Messages API on Claude Platform on AWS.**
Beta. The request needs extended thinking, a deprecated feature, together with the `interleaved-thinking-2025-05-14` beta header. Haiku 4.5 and Claude Opus 4.5 have no other way to interleave.

**4. Claude Opus 4.5 in the Messages API on Amazon Bedrock.**
Not listed. The beta on Amazon Bedrock names only Haiku 4.5. Opus 4.5 joins it on bedrock-runtime, the Claude API, Claude Platform on AWS and Claude Models on Google Cloud (Anthropic managed).

**5. Claude Haiku 4.5 in Managed Agents on the Claude API.**
Not listed. The beta belongs to the Messages API, and Managed Agents carries neither Haiku 4.5 nor Opus 4.5 for this feature.